**Can Claude hand maths and science questions over to Wolfram Alpha?**

*I'm building a little Q&A bot, and I'd like the numbers to come from a real computation engine. Is there an official example of wiring Claude up to Wolfram Alpha?*

Yes. The Claude Cookbook recipe "Using the Wolfram Alpha LLM API as a tool with Claude", written by Alex Albert and published on April 3, 2024, demonstrates exactly that in Python with the Claude API. A tool, in this setting, is a function that your program describes to Claude and runs when Claude asks for it. The recipe exposes the Wolfram Alpha LLM API as such a tool: Claude sends a query, Wolfram Alpha computes a response, and Claude uses that response to answer the user's question. Its sample questions include the square root of 1764 and the distance between Earth and Mars.